Looking up sessions in Claude Managed Agents (beta) without an SDK depends on whether you already have a session ID. With no ID in hand, list the sessions by sending a GET request to `https://api.anthropic.com/v1/sessions`. With an ID, append it to that path to read that session's details: `https://api.anthropic.com/v1/sessions/$SESSION_ID`. The headers are identical in the two cases.

```bash
curl https://api.anthropic.com/v1/sessions/$SESSION_ID \
  -H "Content-Type: application/json" \
  -H "x-api-key: $ANTHROPIC_API_KEY" \
  -H "anthropic-version: 2026-10-21" \
  -H "anthropic-beta: managed-agents-2026-04-01"
```

Dropping `/$SESSION_ID` from this cURL command turns it into the list request.